A comment in the requirements file of a flash-sale alert writer reads "needed for async Claude client," next to `httpx-aiohttp`. The service uses `DefaultAioHttpClient()` so that its requests travel over aiohttp, and the developer, now on the `anthropic` Python SDK 1.x, is unsure whether the comment still holds.

It no longer does. In 1.x the aiohttp transport ships inside the SDK, and the SDK's `aiohttp` extra installs only `aiohttp`. A pin that exists solely so `DefaultAioHttpClient()` works can be deleted:

```
# Remove
httpx-aiohttp

# Keep
anthropic[aiohttp]>=1,<2
```

The extra keeps its name, and `anthropic.DefaultAioHttpClient` is unchanged in 1.x. The removal has one condition: the pin must serve no other purpose. Searching the code for `httpx_aiohttp` before deleting shows whether any module uses the package for something besides the Claude client.